# Why an outbound proxy cannot stamp one header on all Managed Agents traffic

Suppose several internal services call Claude Managed Agents over raw HTTP through a shared proxy, and someone proposes that the proxy append `anthropic-beta: managed-agents-2026-04-01` to every request. Managed Agents is in beta, so the requests do need a beta header.

**Where the idea holds.** That single value enables most of the product: Agents, Environments, Sessions, Events, Session Resources, Session Threads, Outcomes, Multiagent, Vaults, Credentials and Deployments, eleven features in all. A `POST /v1/agents` or `POST /v1/sessions` request is served correctly by the rule. So is a Files API listing filtered by `scope_id` to one session, for which the raw HTTP form is exactly that header line. Callers outside the proxy express the same thing as `betas: ["managed-agents-2026-04-01"]` in the Anthropic SDK or `--beta managed-agents-2026-04-01` in the `ant` CLI.

**Where it fails.** Memory Stores is not among the eleven. On memory store endpoints, `agent-memory-2026-07-22` takes the place of `managed-agents-2026-04-01`. A service that correctly sends the memory header would have the second value appended by the proxy, and the API rejects that pair with status 400.

**Where a naive fix fails.** Switching to the memory header whenever a request concerns a memory store goes too far. Attaching a memory store to a session is a session call, and it stays on `managed-agents-2026-04-01`.

A workable proxy rule depends on the endpoint:

| Request target | `anthropic-beta` value |
|---|---|
| Memory store endpoint | `agent-memory-2026-07-22`, without `managed-agents-2026-04-01` |
| Session call, including attaching a memory store | `managed-agents-2026-04-01` |
| `files.list` filtered by `scope_id` | `managed-agents-2026-04-01` |